**Packaging repeated workflows as slash commands**

Users often ask for the same thing over and over: summarize a thread, draft a reply, explain an error. A Model Context Protocol (MCP) server can offer these canned workflows as `/summarize-thread`, `/draft-reply` and `/explain-error`. The primitive for this is the prompt, a message template with parameters that the user selects in the host. The reference on resources and prompts in the `build-mcp-server` skill (`mcp-server-dev` plugin) says the approach needs close to no code and has high UX leverage.